**I manage a support team that lives in Jira. I assumed Atlassian's pitch for AI agents is that we design brand-new processes around them. Is that right?**

That is not how Anthropic's case study on Atlassian frames it. Its starting point is that the workflows already exist. Sherif Mansour, Head of AI at Atlassian, put it this way: "Our customers run billions, with a B, of workflows in Jira and Confluence." The opportunity the case study describes is finding the steps inside those existing workflows where an AI agent can do one of three things: deflect a ticket, surface a lead, or cut the time a task takes. For a support team, ticket deflection is the example closest to daily work.